**Why did my Claude Code session start in auto mode when I never chose it?**

*I believed auto mode was only the starting mode on certain subscription plans.*

That depends on your version. In Claude Code v2.1.283 or later, auto mode is the built-in starting permission mode for interactive terminal sessions and VS Code sessions. The plan restriction you remember belongs to earlier versions, where auto mode is the built-in starting permission mode only on Pro, Max, Ultra, and Team plans.

Auto mode is the permission mode in which a classifier model reviews actions in your place, so Claude Code runs most of them without prompting you. It still asks before actions that match your explicit ask rules.